**`Vaults.Credentials` in Go, `vaults.credentials` in Python and TypeScript**

`Vaults.Credentials` is the Go SDK resource for credentials in Claude Managed Agents (beta), and `client.beta.vaults.credentials` is its Python and TypeScript equivalent. Credentials are nested under vaults and mirror the six vault methods: `create`, `retrieve`, `update`, `list`, `delete` and `archive`. They add one method that vaults lack, `mcp_oauth_validate`, which Go spells `McpOauthValidate`.

```go
// Go
client.Beta.Vaults.Credentials.New
client.Beta.Vaults.Credentials.McpOauthValidate
```

```python
# Python
client.beta.vaults.credentials.mcp_oauth_validate
```